**Last beta header left in my Claude Opus 4.1 code is the tool streaming one. After I deal with it for Claude Opus 5.6, do I still need a beta call?**

No, provided that nothing else in the request uses a beta feature. Drop `fine-grained-tool-streaming-2025-05-14` and move the setting onto the tools: add `eager_input_streaming: true` to each user-defined tool that needs fine-grained tool streaming. The same replacement applies to code coming from Claude Opus 4.5.

Once a request to Claude Opus 5.6 uses no beta feature, send it with the SDK's standard Messages method, which in Python is `client.messages.create(...)`. Decide this per request, because one that adopts a beta feature such as task budgets still needs that feature's header.